To compare agent revisions, a language-learning company tags every lesson with the id and version of the agent that wrote it. Some records from its Claude Managed Agents (beta) sessions end up with blank tags.

The tags come from the `agent` field of each `SessionThread`, the object describing one agent's thread, and that field has three shapes:

- **Normal threads:** a resolved snapshot of the agent config, with `id`, `name`, `model`, `system`, `tools`, `skills`, `mcp_servers` and `version`.
- **Advisor threads**, for an advisor consulted mid-turn: only `{"type": "advisor", "model": ...}`.
- **Agents that a workflow or the coordinator defines:** the `inline` form, which is the session agent's config without `id`, `version` or `multiagent`, and with its own `name`, `description` and `system`.

The blanks are advisor and inline threads. The tagger can fall back to `model` for advisors and to `name` for inline agents.